**Which beta headers does `fallbacks` accept, and can I pair it with a fallback credit token from an earlier refusal?**

Server-side fallback on the Claude API recognizes two: `server-side-fallback-2026-07-01` and `server-side-fallback-2026-06-01`. Sending `fallbacks` with any other `server-side-fallback` beta returns a 400 error.

Each of the two also acts as a fallback credit beta. That's why a refusal has the token fields, and why a request that used `fallbacks` and still ended in a refusal can return a token.

You can't combine them in one call, though. A fallback credit token isn't accepted in a request that also has `fallbacks`, so remove that field from the request that carries the token.